A front-end engineer on a state agency's staff portal has the meeting sitting in a panel beside a case list, and she needs that panel to use Zoom's government endpoints. Her layout uses Component View, the embeddable mode of the Zoom Meeting SDK for Web, installed from npm. The Zoom plugin's web reference in Anthropic's knowledge-work-plugins repository configures Zoom for Government (ZFG) for Component View entirely through `client.init()`:

```javascript
const client = ZoomMtgEmbedded.createClient();
client.init({
  assetPath: 'https://source.zoomgov.com/{VERSION}/lib/av',
  webEndpoint: 'www.zoomgov.com'
});
```

`assetPath` is a single URL on `source.zoomgov.com` ending in `/lib/av`, with `{VERSION}` as a placeholder, and `webEndpoint` is `www.zoomgov.com`. Client View, the full-page mode, does the equivalent with `ZoomMtg.setZoomJSLib` instead of `assetPath`. Government applications apply for SDK credentials at the ZFG Marketplace, marketplace.zoomgov.com.